How long representations and warranties survive, what they disclaim and how far their scope reaches are the three points to check in that part of a contract. A confidentiality clause is examined for its scope, term, carveouts and return/destruction obligations. Data protection review turns on cross-border transfers, breach notification, sub-processors, processing terms and the requirement for a DPA, or data processing agreement. All of these are key review points in review-contract, a skill of Anthropic's Legal Productivity Plugin.